An alert fires each time a fantasy-football advisor is deployed: the opening call reports zero reused tokens and almost no ordinary input. The developer suspects that the prompt never arrived.

Those numbers are the expected ones for a first request under the four-breakpoint prompt caching pattern in the Messages API. The advisor sends `claude-opus-5-6` a request with `"cache_control": {"type": "ephemeral"}` on the last tool, the instructions, the RAG documents (retrieved player reports) and the final user message.

On that first request, `cache_read_input_tokens` is 0 because there are no cache hits. The prompt shows up under `cache_creation_input_tokens`, which counts all cached segments: tools, instructions, RAG documents and conversation history. The `input_tokens` field counts only tokens after the final cache breakpoint, so it is near 0 when that breakpoint is on the final user message.

The Python SDK displays all three with `print(response.usage.model_dump_json())`.